**The computer use agent loop**

The agent loop is the code that keeps a task moving with Claude Platform's computer use tool (`computer_toolset_20260801`). On each pass, it takes Claude's tool calls, runs them through your action handlers (the functions that perform screenshots, clicks and typing), and sends the tool results back to Claude. It repeats until a response contains no member tool calls, that is, no requests for the toolset's individual actions. It is the last of the implementation steps and wraps the handlers and the call processing.